A developer building a game-localization tool estimates Claude API costs by dividing character counts by a fixed number. The estimates drift between English dialogue, Japanese dialogue and script files. A single ratio can't hold, because the number of tokens (the pieces of text that models process) depends on the model's tokenizer, the language and the type of content.

Token counting replaces the guess. The developer counts the request with Token counting, supplying the ID of the model that will run it. The model ID matters: Claude 4.7 and later models and Claude Mythos Preview (`claude-mythos-preview`) produce approximately 30 percent more tokens for the same text than earlier models, so a count taken on an earlier model doesn't carry over to them.